A utility engineer knows his company's pole inspection records sit somewhere in a connected database, but he has forgotten the table name. He wants to find the table, check its fields and get it onto a map.

The Felt Maps plugin on the Claude marketplace, which links Claude to the Felt GIS platform, has six data source tools:

```
browse_data_sources
browse_data_source_tables
inspect_data_source_table_columns
get_tabular_data_from_data_source
add_data_source_table_to_map
create_layer_from_data_source
```

Their names line up with his task. Locating the records matches `browse_data_sources` and `browse_data_source_tables`, and checking fields matches `inspect_data_source_table_columns`. If he wants rows and columns back, `get_tabular_data_from_data_source` is named for that. Two tools are named for the mapping step: `add_data_source_table_to_map` and `create_layer_from_data_source`. The plugin's listing names Databricks, Snowflake, BigQuery, PostgreSQL and S3 as databases and storage Claude can query when connected.